In the `fto-triage` skill, which belongs to the ip-legal plugin of Anthropic's claude-for-legal repository, the last intake question is about timing: how close the product is to launch. The skill describes two situations. With launch months out, the freedom-to-operate triage is early, and design-around (changing the product to avoid a patent) is on the table. With the product already shipping, the skill says the work is in "cover-our-downside mode."